# How to keep a Claude Code mod's pane updating every second

Use this when a pane drawn by your Claude Code mod shows something that moves without any user action: a clock, a countdown, or a value that comes from outside the session. Claude Code reruns your `ui.render` hook, the function that returns what to draw, when the site's props or the terminal width change. It never reruns the hook on a schedule, and it doesn't notice changes to your module's variables. You supply the schedule.

**1. Start the timer in `session.start`.** This JavaScript example counts seconds and asks for a redraw on each tick. `$.clock.every` takes its interval in milliseconds.

```javascript
let seconds = 0

on('session.start', async ($, e, next) => {
  $.clock.every(1000, () => {
    seconds += 1
    $.ui.invalidate('ui.render')
  })
  return next(e)
})
```

If your module has a `session.start` hook already, put the `$.clock.every` call inside that one.

**2. Read the value when you draw.**

```javascript
on('ui.render', { component: 'Pane' }, async ($, e, next) => {
  if (e.requestId !== 'timer') return next(e)
  const { Text } = $.ui.resolve(e)
  return Text({ children: ['Seconds: ' + seconds] })
})
```

With an interval of `1000`, the hook runs once a second.

**3. Expect a fresh timer after a reload.** Once the module reloads, the old timer stops and the new instance of the module starts its own.

**4. Don't count on a shorter interval for smoother motion.** Claude Code throttles how often a site redraws. Requests that arrive faster than the limit merge into a single redraw, in which your hook runs once and reads the data as it stands then. The newest value appears, the ones in between are skipped, and no animation can outrun the limit.